**Completed work rides along with the next set of answers**

A finished background call doesn't need a `wait` call to be delivered. Suppose the `api` tests complete just before a Claude Messages API response asks for `list_packages`. Anthropic's Python example for async tools replies with one `user` message: the package list first, the test outcome after it. This works because the loop looks for finished calls whenever a response has tool calls, even when its hold limit is 0 seconds. The lookup is `take_finished(limit)`, and the order is fixed by `[*first_results, *late_results]`.